`company-profile.md` is the file in Anthropic's claude-for-legal that holds company details shared across all 12 plugins: company name, industry, jurisdictions, practice setting and stage. The `/privacy-legal:customize` skill tells Claude to write changes to these details here:

```
~/.claude/plugins/config/claude-for-legal/company-profile.md
```

Claude is also to note: "This change affects all 12 plugins — any plugin that reads your jurisdiction footprint now sees [new value]."